To keep control over how much the model thinks after leaving Claude Sonnet 4.6, Python SDK code swaps a token count for a named level. The old Messages API call used `model="claude-sonnet-4-6"`, `max_tokens=16000` and `thinking={"type": "enabled", "budget_tokens": 10000}`. Its Claude Sonnet 5.6 counterpart looks like this:

```python
client.messages.create(
    model="claude-sonnet-5-6",
    max_tokens=16000,
    thinking={"type": "adaptive"},
    output_config={"effort": "medium"},  # or "max", "xhigh", "high", "low"
    messages=[{"role": "user", "content": "..."}],
)
```

Here `max_tokens` stays at 16000 and `budget_tokens` is gone. The five available levels, listed in the code, go in the `effort` key of `output_config`.